A credit analyst moves between two firms' buyout spreadsheets and notices that one shows cash going out as negative numbers while the other shows it as positive. She wants to know which way Claude will go when it fills in hers. The lbo-model skill in Anthropic's anthropics/financial-services repository does not pick a side. It notes that LBO (Leveraged Buyout) templates differ in sign convention, with some using negative numbers for outflows and some using positive.

Its instruction to Claude is to follow whichever convention the template uses and to stay consistent throughout. If her template records outflows as negatives, Claude is to record them as negatives across the whole model; if it records them as positives, Claude is to do the same.